**Briefing for a Claude API developer moving to Amazon Bedrock**

You have been sending Messages API requests to the Claude API, and your project will now use Claude in Amazon Bedrock. Here is what carries over and what you have to arrange.

*Your request shape carries over.* Claude in Amazon Bedrock exposes the Messages API at `/anthropic/v1/messages` on the `bedrock-mantle` endpoint, in the same shape that the Claude API uses.

*AWS takes over the surroundings.* Authentication, billing and security boundaries become AWS-native. Inference runs on infrastructure that AWS manages and to which Anthropic personnel have no access, a property called zero operator access. That is why sensitive applications can be built wholly within the AWS security boundary.

*You need an AWS account with model access.* Amazon Bedrock model access has to be enabled for each Claude model that you plan to call. The AWS CLI helps with managing credentials, but installing and configuring it is optional.

*Access is decided per model.* Amazon Bedrock defines the criteria for every Claude model separately. These six are open to all Amazon Bedrock customers:

- Claude Fable 5.1
- Claude Fable 5
- Claude Opus 4.8
- Claude Opus 4.7
- Claude Sonnet 5
- Claude Haiku 4.5

If your project depends on a different model, look up its criteria under Amazon Bedrock model access in the AWS console.

*You choose one of three ways to authenticate.* A Bedrock service role is the recommended path. IAM assumed roles are the second option. Bearer tokens, which replace request signing, rank last, since AWS advises signing with temporary AWS credentials wherever that is possible.